**Q: We want to cut off a federation rule in one workspace. My colleague says destroying the per-workspace Terraform resource always does it. Any catch?**

There is one. In the Anthropic Terraform provider, running `terraform destroy` on `anthropic_federation_rule_workspace` disables the federation rule in that workspace. However, when the rule has `applies_to_all_workspaces` set to `true`, it stays enabled in that workspace even after the destroy.

Check that setting on the rule before you rely on the destroy to turn it off. Also keep the two resource types apart: destroying `anthropic_federation_rule` itself archives the rule permanently, which is a broader action than disabling it in a single workspace.